Where does the thinking setting go when hundreds of requests travel together? A developer at a property-management firm is asking this while queuing tenant maintenance threads for `claude-haiku-5-5`. She assumed one setting at the top of the job would govern how every thread handles reasoning that no longer matches its edited history.

In the Message Batches API, the `block_binding` object belongs inside each item's `params.thinking`. It holds `prefix_mismatch_behavior`, which decides what happens when a thinking block fails the prefix check because earlier content changed after Claude wrote it. The relevant part of one item looks like this:

```json
{
  "params": {
    "thinking": {
      "type": "adaptive",
      "block_binding": {
        "prefix_mismatch_behavior": "drop_block"
      }
    }
  }
}
```

The setting's beta header is `anthropic-beta: thinking-binding-controls-2026-08-01`. With `"error"` instead, a failing item resolves as `errored`. An item without the setting never gets the 400 error: the API drops invalid blocks or, on some models, can let them through.